Suppose a chat application shortens an old message and then sends the conversation again with its thinking blocks intact. With preserved thinking on Claude Haiku 5.5, Claude Sonnet 5.5, Claude Opus 5.5, Claude Mythos 5.1 or Claude Fable 5.1, the Claude API rejects that request. On Claude Sonnet 5.6, Claude Opus 5.6, Claude Mythos 5.2 and Claude Fable 5.2 the rejection applies to all accounts. The status is 400, and the message is `Invalid signature in thinking block ... bound to a different conversation`.